Claude Mythos was in use at KPMG to identify system vulnerabilities, according to Todd Lohr, KPMG US Vice Chair and Head of Client Technology & Innovation, in an interview published November 23, 2026. He said the firm was applying cyber AI more broadly to defend against those vulnerabilities. Lohr described this as an area where KPMG was investing heavily alongside partners like Anthropic.